**A length limit on a text column**

Suppose the database clips long strings, and a reasoning block from Claude Fable 5.2 is saved through it. Replaying the clipped block, or one whose lines were re-wrapped, gets a 400 from the Claude API because the `thinking` block was modified. If an error handler then removes the blocks and resends without logging it, the loss goes unrecorded. Preserved thinking audits group these cases, along with any reordering of the blocks, under thinking handling.